For each sale catalogue it sends to Claude, an auction house wants a database row with two columns: a handle for finding the catalogue again and its size. The developer had planned to measure the file locally and make up a key.

Both values already come back from Claude Platform's Files API. In the TypeScript SDK (0.119.0 or later, no beta header), awaiting `client.files.upload` yields an object that describes the stored file. Its `id` is the file ID, and `size_bytes` gives the size in bytes:

```typescript
const uploaded = await client.files.upload({
  file: await toFile(fs.createReadStream("catalogue.pdf"), undefined, {
    type: "application/pdf",
  }),
});

console.log(`File ID: ${uploaded.id}`);
console.log(`Size: ${uploaded.size_bytes} bytes`);
```

`toFile` is the SDK helper that wraps the stream. The saved `id` is the value that later Messages API requests supply as `file_id` in a content block.